**True or false: five claims about migrating to Claude Opus 5.6**

Each claim concerns Messages API code moving to `claude-opus-5-6`.

**1. A Claude Opus 4.8 customer with a Priority Tier commitment can build its Claude Opus 5.6 capacity plan around Priority Tier.**
False. Commitment holders on Claude Opus 4.8, 4.7, 4.6, 4.5 or 4.1 should plan capacity without it.

**2. Removing unneeded beta headers is a step for Claude Opus 4.7 projects.**
True. Projects on Claude Opus 4.7, 4.6, 4.5 and 4.1 should delete the beta headers that Claude Opus 5.6 has no need for. Claude Opus 4.8 is not among the models with this step.

**3. Only agents on Opus 4 models need to verify that tool results are saved when context editing is in use.**
False. The check extends to Claude Opus 5.5, Claude Opus 5, Claude Sonnet 5.5 and Claude Sonnet 5, in addition to Claude Opus 4.8, 4.7, 4.6, 4.5 and 4.1. It applies only to agents that use context editing.

**4. A Claude Opus 4.6 prompt that forces status messages should be carried over unchanged.**
False. From Claude Opus 4.6, 4.5 or 4.1, progress updates take the place of forced status messages.

**5. A high-volume workload on the Claude API should shift to Claude Opus 5.6 in stages, even if it already runs on Claude Opus 5.5.**
True. Heavy Claude API traffic moves over gradually for every starting model, the most recent ones included.